An open-source contributor finds that small fixes take five minutes while the surrounding chores take fifteen: switching to a git client, wording the commit message, writing up the pull request description.

Claude Code, Anthropic's coding agent, can carry an issue from fix to pull request (PR) in a single request. The Claude Code communications kit offers this template:

```
fix [issue], write a conventional commit, and open a PR with a summary
```

She replaces `[issue]` with the actual problem, for example "fix the off-by-one in pagination, write a conventional commit, and open a PR with a summary." Claude handles the git flow, including branches, commits with conventional messages and PR summaries. Edits and shell commands are gated by permission prompts, and reviewing the diff before it is committed remains the recommended habit.